When requests are slow, workflows fail or AI responses are poor, developers, site reliability engineers (SREs) and their agents need evidence to resolve the incident and improve how the application behaves. The Claude Marketplace listing for ClickHouse Cloud says the analytical database supplies that evidence and helps locate the cause, a use it calls "Observability". A further claim in the same entry is that full-fidelity telemetry stays affordable to retain and fast to query.